The Data Access log types for `claude.googleapis.com` should all be selected when you enable them in a Google Cloud project's audit log settings, because different routes of Claude Models on Google Cloud (Anthropic managed) use different ones. These logs, part of Cloud Audit Logs, cover the messages, batches, files, skills, and models routes. They also cover Claude Managed Agents resources such as credential vaults. All of this logging is off by default, so keeping a record of those requests starts with enabling it.